Wen, a designer, pasted dozens of mockup screenshots into Claude Code sessions while building a site. She cleared the project's data with `claude purge` and assumed the pictures went with it.

They did not. `claude purge` deletes the state Claude Code holds for a project, but images pasted or attached in that project's sessions live in Claude Code's temp directory, which the purge leaves alone. The same is true of each session's scratchpad, the per-session directory where Claude keeps temporary files such as drafts and helper scripts.

The images do have a cleanup path. Claude Code's retention sweep, its age-based cleanup, deletes them once they are older than the `cleanupPeriodDays` setting. Wen's screenshots stay on disk after the purge until they pass that age and the sweep removes them.